**The `toolresult` listener in the supersession pattern**

`app.addEventListener("toolresult", ...)` is where an MCP App widget picks up the election key that decides which copy in a Claude conversation is newest. With the `@modelcontextprotocol/ext-apps` TypeScript SDK, the listener is registered ahead of `await app.connect()`. Given a finite `createdAt`, it stores that value as `orderKey`, keeps `seq` if finite, marks the key finalized and calls `announce()`, the function that broadcasts the key to sibling widgets.

```ts
type CartResult = { items?: string[]; createdAt?: number; seq?: number };

app.addEventListener("toolresult", (params) => {
  const sc = params.structuredContent as CartResult | undefined;
  if (sc && Number.isFinite(sc.createdAt)) {
    orderKey = sc.createdAt;
    seq = Number.isFinite(sc.seq) ? sc.seq : undefined;
    keyFinalized = true;
    announce();
  }
});

await app.connect();
```